**Worked example: from guidelines to a cold email with Brand Voice**

Suppose a sales rep has installed Brand Voice, Tribe AI's plugin for Claude Cowork, and has already run brand discovery, the search that produces a discovery report. The rep also has three PDFs of brand material and names both inputs when asking for guidelines:

```
/brand-voice:generate-guidelines from the discovery report and these 3 PDFs
```

The command synthesizes the materials into LLM-ready guidelines with four parts: voice pillars, tone parameters, a "We Are / We Are Not" framework that gives Claude a clear operating boundary, and terminology standards. Those standards reflect real company language rather than aspirational copy.

Suppose further that two of the documents conflict and the plugin cannot resolve the ambiguity. It surfaces an open question for team discussion and attaches an agent recommendation, which makes the exchange a "confirm or override" interaction and not a dead end. Missing guidelines, or a divergence between the stated brand and the practiced brand, can raise open questions in the same way.

The rep then asks for content, typing the request after the enforcement command:

```
/brand-voice:enforce-voice Draft a cold email to a VP of Sales at a mid-market SaaS company
```

The email is written against the guidelines from the start, as proposals, marketing pages and press releases would be. If the rep later requests an enterprise proposal or a LinkedIn post, the voice stays constant while the tone flexes, with formality, energy and technical depth adapting automatically to each context. The plugin's README says that tone drift and positioning gaps are caught before a prospect or investor sees them.